**Briefing: what the Scapegoat plugin blocks, refuses and checks**

*Subject.* Scapegoat is a plugin listed in the Claude marketplace under the description "Consistent code for Claude." Its listing says that each task passes eight gates and that the plugin keeps hard lines, which are rules that are not to be crossed, such as "test first" and "nothing silent." The purpose given is that the same nitpick is never said twice.

*The guard that waits for consent.* One guard holds back four kinds of action: commits, pushes, `terraform apply` and remote writes. The block is conditional. It lasts until the user types yes.

*The guard that refuses.* A second guard concerns edits. When an edit crosses one of the plugin's hard lines, this guard refuses it.

*The closing check.* Alongside the two guards, the listing names a check on how work finishes: no change ends without a commit message and a tag. Both are required.

*How the three differ.* Each control is aimed at something different. The first looks at particular actions and waits for the user's yes. The second looks at whether an edit crosses a line. The third looks at the end of a change and at whether the commit message and tag are there. Someone using Scapegoat should expect to type yes before Claude can commit or push, and should expect each change to close with a commit message and a tag.